**I've just added the OpenAI Ads by Markifact plugin to Claude and honestly I'm not sure where to begin. Does it come with anything that shows a newcomer around?**

It does. The plugin includes a skill named `getting-started`, which is meant for onboarding or for guidance on the plugin's workflow. According to the Claude marketplace listing, it teaches you how to use the Markifact plugin to discover and run marketing operations, how to select connections and accounts, and how to work with files.

If your question is about how the plugin itself is used, such as choosing which account to work in, `getting-started` is the relevant skill. The plugin's other skill, `openai-ads`, handles the work on OpenAI Ads (ads in ChatGPT).